An Access Transparency record reaches a platform offering Enterprise Frontier Safeguards (EFS) through the platform's own Compliance API Activity Feed and isn't sent directly to customers. Two fields can tie it to a customer. `user_profile_id` is read first. When that field is absent, `resource_details.id`, the message ID, is matched against the platform's log of message IDs. A record that has neither field doesn't name a customer.